**Which Productboard connector tools cover lookup and search on the non-document side?**

Those are in the group of 11 tools whose names begin with `entities_`. For retrieving, searching and operating on entities, the Productboard connector for Claude includes:

- `entities_get_entities`
- `entities_search_entities`
- `entities_hybrid_search`
- `entities_get_entity_relationships`
- `entities_describe_entity_hierarchy`
- `entities_get_entities_guide`
- `entities_entity_operations`

The remaining four `entities_` tools concern fields and portals, and a separate group of 13 `documents_` tools brings the total to 24. Productboard is a product management platform where teams capture customer feedback, plan features and initiatives, and write specs. Claude sees only what the user can see in it.